**A notice held by an interrupt doesn't count as waiting**

An ending notice held by your interrupt isn't treated as work waiting on the budget in Claude Managed Agents (beta). This matters when the session reports `budget_reached` and you raise or remove the budget. The update starts something only if a dynamic workflow run, a thread or an unread ending notice paused at the budget is still waiting. With none of those left, nothing starts, and the session emits a fresh `session.status_idle` that no longer has `budget_reached`.